**Worked example: one proposal through an MCP working group**

Suppose a Model Context Protocol (MCP) working group has ten active WG Members, the sustained contributors who count toward quorum. A significant item within the group's scope is ready for a decision.

*Lazy consensus.* The proposal is announced with a 10-day deadline, the minimum for significant items; a minor item would need at least 5 days. Nobody has to say yes, because silence is consent, and the proposal would be accepted if the deadline arrived without a block. On day six a WG Member posts a documented objection that proposes an alternative design. That is a valid block, since an objection has to offer alternatives or clear criteria for resolution.

*Formal vote.* The block triggers a vote. A request from a Lead, or from three or more WG Members, would have triggered one as well. Quorum is 50% of active WG Members, which is five people in this group. The item is routine, so a simple majority would pass it; a change of scope would need a two-thirds majority. One Core Maintainer comments in favor without calling the comment binding, so it is advisory. Only four WG Members vote, and the vote is documented with rationale.

*Escalation.* Four votes miss quorum, so the matter is unresolved and the Lead escalates it to Core Maintainers, as would also happen with no passage or a contested result. The Core Maintainer group designates one of its members, who should not share an organizational affiliation with the parties. An initial response should come within 5 business days. That Core Maintainer then gives binding guidance, asks for more information, or recommends deliberation by the full Core Maintainer group, and reports back to the working group.